`CLAUDE_PROJECT_DIR` is not limited to hook commands in Claude Code. Hooks use it as the `${CLAUDE_PROJECT_DIR}` placeholder for the directory the session started in, so they can locate scripts whatever the working directory is. Claude Code also sets the variable in the environment of two kinds of servers: stdio MCP servers and plugin LSP servers. Either kind can read it from its environment.